**Owning an outcome in Claude Tag**

Owning an outcome is a shape of standing responsibility in Claude Tag, that is, an ongoing job Claude works at on its own in a channel. The outcome is a specific thing to accomplish or maintain, such as a queue kept under a day old or a migration finished by quarter end. Claude watches what affects the outcome and acts on what it can move. The parts that need a decision it brings to the user, with a recommendation.